A veterinary-clinic scheduling assistant caches each clinic's Claude credentials in memory at startup. Its renewal job got new tokens at noon but left the cache alone, so the next run sent the old value. The clinic could no longer be billed.

The assistant uses Linked billing in Claude Platform OAuth (a Beta Service) to charge each clinic's own Claude organization. Every refresh at `auth.claude.com` replaces the refresh token that was sent, and the cutoff for sending the replaced token again is 30 seconds. Inside that window, the connection, the record tying the clinic's organization to the app's user profile, stays. After 30 seconds the resend gets `invalid_grant` and ends the connection: every token is revoked, the customer shows as **Unlinked**, and nothing can bill them until they link again.

The clinic has to link again, and the job should read the newest stored refresh token before each refresh.